`mountPath` in Java and PHP, `MountPath` in C# and Go, and `mount_path` elsewhere all name the download destination of a memory store. When a self-hosted Claude Managed Agents worker (beta) claims a work item whose session has stores attached, it places each store there and opens the directory to the file tools that the agent already uses in its working directory. Cloud sessions use the identical location under `/mnt/memory/`; a store called "User Preferences" goes to `/mnt/memory/user-preferences/`. The agent learns about the path from the session's system prompt.